**Inputs and outputs of `mint-key`**

`mint-key` adds a key to an environment that already exists on a self-hosted Claude Managed Agents server. It is a command of the admin CLI `cma-server-admin`. Pass the environment's ID as `-env`, and pipe in the server API key together with `-key-file -`. The command prints the new key, while the key's ID and expiry go to standard error.

```bash
echo "$ANTHROPIC_API_KEY" | ./cma-server-admin mint-key \
  -base-url http://127.0.0.1:8400 -env env_01595EKxaaTTGwwY3kyXdtbs -key-file -
```

`http://127.0.0.1:8400` works only while a port-forward to the server is running. If you reach the server at another address, give that address as `-base-url` and skip the port-forward.